On a freshly provisioned Linux server, Ravi types `/sandbox` in Claude Code to limit where Claude's shell commands can write and connect. He expects a list of modes to choose from, but the panel has a single tab and no modes at all.

This means a program that Bash sandboxing needs is missing. In that case the `/sandbox` panel shows only the **Dependencies** tab, which lists each program and marks the missing ones. On Linux, for example, it can list ripgrep, bubblewrap, socat, and the seccomp filter, with bubblewrap marked as not installed and the hint `apt install bubblewrap`.

Ravi installs whatever is marked missing, then restarts Claude Code. If the tab reports Ubuntu's AppArmor restriction, which can stop bubblewrap from starting, he fixes that restriction too.